**Q: Setting up scvi-tools on a CUDA 12.1 machine. I believe I need the `cu121` PyTorch index rather than `cu118`. Correct?**

Correct. The scvi-tools environment reference in Anthropic's Bio-Research plugin matches the PyTorch install to the machine's CUDA version. First confirm the version with `nvidia-smi` and `nvcc --version`. Then run `pip install torch` with an `--index-url` under `https://download.pytorch.org/whl/`, ending in `cu118` for CUDA 11.8, `cu121` for CUDA 12.1, or `cpu` for a CPU-only install.

```bash
nvidia-smi
nvcc --version

# CUDA 11.8
pip install torch --index-url https://download.pytorch.org/whl/cu118
# CUDA 12.1
pip install torch --index-url https://download.pytorch.org/whl/cu121
# CPU only
pip install torch --index-url https://download.pytorch.org/whl/cpu
```